**I added `speed: "fast"` to my Claude Opus 4.7 call. Is that all fast mode takes?**

Not quite, because a beta header was also required. Fast mode, a research preview offering significantly faster output token generation at premium pricing, added Claude Opus 4.7 support on May 12, 2026. The request body set these two fields:

```json
{
  "model": "claude-opus-4-7",
  "speed": "fast"
}
```

Alongside them, the request included the `fast-mode-2026-02-01` beta header. Access mattered too. Waitlist access for Claude Opus 4.7 fast mode was the same as for Claude Opus 4.6 fast mode, and so were the pricing and the rate limits.